**Batches are asynchronous, so async tools should be a natural fit, right? My agent on the Claude API uses the wait tool.**

The names suggest a match, but async tools aren't available in batch requests. Claude's Message Batches API returns a validation error for both pieces of the async tools feature: a `status` field on a `tool_result` block, and the `wait_20261101` tool. Including either one triggers the error.

Tool use in general does work in batches, including all server tools such as web search and code execution. To batch your agent's requests, leave `wait_20261101` out and send `tool_result` blocks without `status`.